While a slow async tool runs on the Claude Messages API, Claude can reach a point where it has no other work and nothing more to tell the user. It needs a way to pause until a result comes in, and the pause itself takes place in the application, which answers the call that Claude makes. That call goes to the wait tool. Every application that uses async tools must list it in `tools` alongside its own tools.

```json
"tools": [
  {
    "name": "run_tests",
    "description": "Run the test suite of one package. A run takes minutes.",
    "input_schema": { "type": "object", "properties": { "package": { "type": "string" } }, "required": ["package"] }
  },
  { "type": "wait_20261101", "name": "wait" }
]
```